`claude-lock.json` is the lockfile in which the Linear × Claude Managed Agents bridge quickstart (`anthropics/claude-quickstarts`) keeps the IDs of its agent and environment. It is written by the `ant` CLI after authentication:

```bash
ant auth login    # or export ANTHROPIC_API_KEY
ant apply agents environments
```

The second command creates the agent and the environment and records both IDs in the lockfile. The bridge reads the file at startup, which means there is nothing to paste into `.env` for those two IDs.